Claude-powered artifacts, which let people build and share AI-powered apps in the Claude app, were offered in beta. Anthropic's article dated July 25, 2025 said the capability was available to Free, Pro, Max, and Ultra plan users. An update on that article, dated July 31, 2025, announced that it was now available on Team and Enterprise plans as well.